The `version` field of a Skill reference in a Claude API Messages request accepts a version ID, `latest`, or, for Anthropic Skills only, the catalog version. Integrations built on the `skills-2025-10-02` beta identified versions by epoch-microsecond strings. When migrating off that beta, each stored string of that kind gives way to the version's `id` or to `latest`. This Python `container` value pins a custom Skill by ID:

```python
container = {
    "skills": [
        {
            "type": "custom",
            "skill_id": "skill_01AbCdEfGhIjKlMnOpQrStUv",
            "version": "skver_01AbCdEfGhIjKlMnOpQrStUv",
        }
    ]
}
```